The Claude for Financial Advisors security policy, kept as SECURITY.md in the anthropics/claude-for-financial-advisors repository on GitHub, states that Anthropic's security program is managed on HackerOne. It points to two places there. One is the HackerOne submission form, through which validated vulnerabilities are reported. The other is the Anthropic HackerOne page at https://hackerone.com/anthropic, which carries the guidelines of the program.